**Pull request template: experiments in a Claude migration cost search**

Complete this template for every experiment in an eval-driven cost-reduction search on a Claude API app. Such a search typically takes place while migrating from an older model and prompt to a current one. It is the procedure that an eval hillclimb loop (repeatedly changing the app and scoring it on an eval) follows when the stated goal is cost.

**1. Lever changed.** Name what this PR alters, such as the model or the effort setting.

**2. Position in the search order.** State which step the experiment belongs to and confirm that earlier steps are finished. Reviewers reject out-of-order work, because a step that runs late corrupts or wastes the ones between.

**3. Step 0, caching health, re-verified after this change.** Tick all three boxes:

- [ ] Cache breakpoints are set.
- [ ] No dynamic content sits in the cached prefix, the leading part of the prompt that is reused.
- [ ] Responses report a nonzero `cache_read_input_tokens`.

A zero in that field means the health check has failed. A pass from an earlier PR does not carry over to this one.

**4. Results.** Report cost and eval score. The target is reduced cost at equal-or-better quality.

*Note for reviewers.* Do not accept "caching on versus off" as an experimental arm. Prompt caching is configuration and not a search lever. It comes first because its health decides whether the cost numbers in item 4 are accurate, and its dominant failure mode is silent invalidation.